# Decision guide: choosing a key for a Claude Compliance API integration

Anthropic's Compliance API accepts Compliance Access Keys (`sk-ant-api01-...`) and Console Admin API keys (`sk-ant-admin01-...`). Choose by what the integration will call.

**You need only the Activity Feed.** A Console Admin API key created while the Compliance API was enabled can call `GET /v1/compliance/activities`. To narrow the results, pass activity-type strings such as `claude_chat_created` to the `activity_types[]` filter.

**You need user content.** Chats, messages, files, artifacts, projects, sessions, organization users, user preferences and group members are readable with the scope `read:compliance_user_data` or the audit scope `read:org_audit`. With neither, the call returns a 403 `permission_error`. An Admin API key from the Claude Console's Admin keys page can't hold `read:compliance_user_data`, so create a Compliance Access Key in claude.ai and select that scope.

**You need to delete projects in the new projects experience.** Besides the `delete:compliance_user_data` scope, the origin of the key sets its reach:

* A Compliance Access Key created in claude.ai after June 2026 deletes such projects only within the organization where it was created.
* A key created at admin.claude.com can delete them in any organization under your parent organization, and so can most older keys that work across all organizations.

An organization's compliance settings can still refuse a delete with a 403, whatever scopes the key carries.

**You have a key whose only scope is `read:compliance_org_settings`.** That scope is retired, so the key needs a replacement. Make a new Compliance Access Key with `read:compliance_org_data`, switch the integration to it, and then delete the old one.

Select every needed scope at creation. A Compliance Access Key's scopes are immutable, and adding one later means creating another key.